Paying per seat for Claude Code, with pay-as-you-go (PAYG) available as well, describes the billing model of Claude for Teams. A buyer who wants to learn what Claude for Enterprise costs takes another path and gets in touch with Anthropic's sales team, which arranges pricing for that plan.